**The IP allowlist on our OAuth server blocks Anthropic. Do the usual "add a custom connector" steps still apply to an MCP server behind a Claude Enterprise tunnel?**

Often they don't. When the authorization server's source-IP allowlist blocks Anthropic, or the server is inside your network, work out which case you're in before anyone adds the connector:

- **The authorization server has no route on the tunnel:** set up OAuth sign-in in place of the standard connector steps.
- **It has a route but no split metadata:** set the Tunnel OAuth configuration in place of the standard steps.

Only with both a route and split metadata do the standard steps apply, after you check that `authorization_servers` in the MCP server's `/.well-known/oauth-protected-resource` lists that route's hostname.